The signup automation at a developer-tools company creates a fresh identity record for every client it processes. Two names in this week's queue don't suit that. A robotics lab has had a record since last year and is keeping it, and a mobile studio buys API access to Claude from the company.

The company serves both through Amazon Bedrock and is onboarding them to Enterprise Frontier Safeguards (EFS), which keeps retained prompts and responses in customer-controlled storage. The identity record is a user profile, which identifies an end customer to Anthropic and is linked to that customer's own Bedrock project. For the lab, the company marks the existing profile as eligible instead of creating another. For the studio, and any end customer who buys API access from the platform, the company sets the profile's access type to `passthrough`.